SEP-994, the Model Context Protocol (MCP) Process SEP on shared communication practices created on 2025-07-17, has the status Final. It is kept as a historical record that shows the design as it was accepted. Protocol changes made after finalization do not appear in its text. For authoritative requirements, a reader should consult the current MCP specification and the changelog that goes with it, not SEP-994.